**I assumed `/big-bets` only sees my repo. Is there any way to give it our invoices so it spots more savings?**

There is. The `/big-bets` command in Claude Code (in public beta on some plans) researches high-value jobs in a cloud session, and you can feed that session more material. After the run starts, open its cloud session and attach your project's bills and usage data. That helps Claude find more jobs.

Claude can also use the connectors you've already set up. To steer it toward a particular connector, send a message in the session that names it. Both steps take place in the cloud session itself, once it is running.